While converting a woodworking cut-list calculator away from a fixed reasoning budget, its author typed the new depth setting into the slot where the old number had been, inside `thinking`. That is the wrong place. With adaptive thinking on the Claude API, `thinking` holds the type `"adaptive"`, and `effort` belongs to a separate parameter, `output_config`.

The old extended thinking call, deprecated on Claude Sonnet 4.6, passed `thinking={"type": "enabled", "budget_tokens": 10000}`. The corrected Python Messages API call is:

```python
client = anthropic.Anthropic()

prompt = "How many 8-foot boards do I need for six 30-inch shelves?"

response = client.messages.create(
    model="claude-sonnet-4-6",
    max_tokens=16000,
    thinking={"type": "adaptive"},
    output_config={"effort": "high"},
    messages=[{"role": "user", "content": prompt}],
)
```

`budget_tokens` is gone entirely. `max_tokens` remains, and it has to leave room for both the thinking and the answer.